**What could someone do with both of an MCP tunnel's tokens?**

*I run the forward proxy for our network and want to understand what passes through it for this Claude Enterprise tunnel.*

A party with the setup token and the connect token together can impersonate the stack's own proxy, `mcp-proxy`. Whether your forward proxy is in that position depends on what it inspects. When it intercepts TLS on all of the stack's connections, it can read the setup token, the connect token and the tunnel hostnames.

The step to take is revoking the setup token after setup. If you don't trust the forward proxy with both tokens in the first place, exempt the tunnel client from inspection, which keeps the connect token hidden.